Marcus administers Claude for a large consultancy with a workspace for each client project. One span export lists about 800 workspaces, and he wants to change which ones it includes.

The relevant setting is the `workspaces` parameter of the Claude API's Update a Telemetry Destination endpoint, `POST /v1/organizations/telemetry_destinations/{destination_id}`. A telemetry destination is an OpenTelemetry endpoint that receives the spans of the workspaces it covers, and `workspaces` sets the new workspace scope in the same form as on create. The field can't be `null`, and leaving it out keeps the stored scope.

Marcus's list is too long for the edit he has in mind. The API refuses an update that changes the scope's type or sends `workspace_ids` while the destination's list has more than 750 workspaces. With roughly 800 on the list, both kinds of change are refused for this destination.